Seven arguments describe each custom frame handed to the Zoom Video SDK on Windows, as documented by the Send Raw Video example in the partner-built Zoom plugin (anthropics/knowledge-work-plugins). In order, they are `char* frameBuffer` (Y plane or full frame), `char* uBuffer`, `char* vBuffer`, `int width`, `int height`, `int frameLength` and `int rotation`. The outcome comes back as a `ZoomVideoSDKErrors` value. The method in question is `sendVideoFrame`, which the example's send loop calls this way:

```cpp
ZoomVideoSDKErrors err = m_sender->sendVideoFrame(
    yBuffer,
    uBuffer,
    vBuffer,
    m_width,
    m_height,
    ySize,
    0  // rotation
);
```